**I've clicked all over platform.claude.com looking for how Claude Opus 4.8 did in safety evaluations, and I keep landing on specs and pricing. Am I missing a page?**

The document you're after lives on a different domain. It is called the system card, and for Claude Opus 4.8 it is hosted on anthropic.com:

https://www.anthropic.com/claude-opus-4-8-system-card

The system card holds two kinds of material: the safety evaluations of Claude Opus 4.8 and the decisions that were made about deploying the model. The Claude Opus 4.8 overview in the Claude Platform docs links out to it, alongside the context window, output limits, prices and model IDs that you have been finding.